A smart-home hobby project collects firmware files from device makers' websites. Its author lets the browser save into the same working folder where Claude runs shell commands, because one folder seemed simpler.

With the browser toolset in the Anthropic Python and TypeScript SDKs (beta), downloads should get a directory of their own, named in the file policy as `download_dir` (TypeScript: `downloadDir`). The developer creates it personally, with mode `0700`, and mounts it with the options `noexec,nosuid,nodev`.

Placement matters as much as permissions. Any other tool that Claude can call, such as a shell or a file tool, should be unable to reach the directory, which rules out the shared working folder. The directory also can't be an upload root, sit inside one, or contain one. The firmware files stay unread and unexecuted until a person decides otherwise.